**Comparison: where the environment key goes in four Managed Agents self-hosted demos**

A self-hosted environment in Claude Managed Agents is a work queue that is reached with an environment key. The self-hosted sandbox demos in Anthropic's claude-quickstarts repository differ on whether that key enters the sandbox where the agent works.

| Demo | What runs in the sandbox | Credential in the sandbox |
|---|---|---|
| `docker/` | `ant beta:worker run` | The environment key |
| `cloudflare-containers/` | `ant beta:worker run` | The environment key |
| `docker-memory/` | Python SDK `EnvironmentWorker` | A per-session token |
| `openshell/` | `ant beta:worker run` | A per-session token |

**The key goes in.** The baseline `docker/` demo uses the environment key both on the host, which runs `ant beta:worker poll`, and in every container. Since an agent is able to read its container's environment, the containers shield the host but leave sessions unprotected from one another. The webhook-started `cloudflare-containers/` demo, in which a Cloudflare Worker starts one Cloudflare Container per session, also puts the key into the container. It should be used only when sessions trust each other.

**The key stays out.** Containers in `docker-memory/` never receive the environment key. Each authenticates with a token issued per session, so one session cannot reach another session's work or memories. The `openshell/` demo keeps the key out of its NVIDIA OpenShell sandboxes without any SDK worker: host and sandbox both use the `ant` CLI, and `ant beta:worker run` reads the per-session token from stdin through `--work-secret-file`. Each OpenShell sandbox is also governed by `policy.yaml`, which contains a filesystem allowlist and a single network rule covering six routes on `api.anthropic.com`.